**Q: Which guardrails apply to pricing in the commerce-agents merchant agent, and what is the fallback when a permanent change is too large?**

Anthropic's pricing-promotions skill names three guardrails: the per-change item cap, the movement caps, and protected fields such as a regulated fee. When a permanent move would exceed `max_price_delta_pct`, the cap on permanent price moves, the alternative is a date-bound promotion, and the skill's reason is that promotions end. Claude is told to offer that promotion for the operator to choose. It is told not to stage the promotion in the permanent move's place unasked, so the switch happens only after the operator picks it.